Amara owns her company's Claude Team test organization and has just added a staging MCP server as a custom connector. She wants users connected without each one clicking through a consent page, but she isn't sure where the controls are.

They are in the auto-connect setup for Enterprise Managed Auth, available on Team and Enterprise plans. She opens the connector and clicks **Set up** on the **Auto-connect** row. If the connector has tabs, that row is on the **Configuration** tab.

Under **Identity source** she picks who signs the identity assertion, the token that names the user:

- **IdP-managed**: the organization's identity provider issues it.
- **Claude-issued**: Claude issues it.

With **IdP-managed**, she follows the first step under **Setup guide** to register Claude and the connector in Okta. Okta's Cross App Access guide for AI agents covers the Okta Admin Console steps.